**Error: `a request with a running or late result needs an entry for the wait tool`**

`a request with a running or late result needs an entry for the wait tool` is part of a 400 `invalid_request_error` message from the Claude Messages API. It appears when `messages` contain a running result (a `tool_result` with `status: "running"`) or a late result (one that follows an earlier result of the same call) and `tools` has no entry for the wait tool. Adding the wait tool to `tools` fixes it.